**One mod test for both the terminal and the Desktop app?**

*My Claude Code mod's pane has to work in the terminal and in Desktop. I assumed I'd need a separate test file for each. True?*

No, a single test can cover both. `$.ui.mount` draws a render site through your mod's `ui.render` hook, and its `surface` field names the app to draw for, such as `'terminal'` or `'desktop'`. Loop over the values, mount once per app, run your checks, and unmount before the next pass:

```typescript
// PANE is everything Claude Code passes to the hook, apart from the app
for (const surface of ['terminal', 'desktop'] as const) {
  const ui = await $.ui.mount({ ...PANE, surface })
  await ui.press({ key: 'tab-two' })
  expect(await ui.find({ type: 'Text', text: /^Count: \d+$/ })).toBeDefined()
  await ui.unmount()
}
```

Run it with `claude plugin test` from the plugin directory.